MCP Events is an official Model Context Protocol (MCP) extension for subscriptions to events in upstream systems. A subscriber can receive those events in three ways: by polling, by push, or by webhook. The extension lives in the `modelcontextprotocol/ext-events` repository and is at the Beta stage of the extension lifecycle, where real usage is welcome and breaking changes are documented. Its destination, either Stable status or promotion into the core specification, is not yet stated.